Rafael plans to rebuild his trace collector over a weekend. He assumes that he can pause the export from the Claude API and receive the backlog on Monday.

The pause exists, but the backlog does not. A Claude API telemetry destination, which is a registered OpenTelemetry endpoint, has a `state` object whose `type` is either `enabled` or `disabled`. An enabled destination receives the spans of the workspaces it covers, and every new destination starts that way. A disabled one gets no deliveries at all, and spans produced during that time are not sent to it afterwards.

```json
{
  "state": {
    "type": "enabled"
  }
}
```

If Rafael disables his only destination, the weekend's spans never reach his collector. Because a workspace's spans go to every enabled destination covering it, a second enabled destination with a working endpoint would receive them in the meantime.